**`Local sessions are not available.` Did I send a bad session ID?**

Your ID is not the cause. In the Claude Compliance API, local sessions are the ones that run on users' machines, and this 404 appears while their endpoints are unavailable to your parent organization. During that time every local session call returns it, including the list call, which takes no session ID in the first place.

The condition can be temporary. Leave your queued session IDs in place so that you can process them if the endpoints become available again. This differs from the usual advice for a 404 that names a resource, where you remove the ID from your queue.